Halfway through a conversation, a travel booking bot needs to run slow fare searches in the background. Its developer tries to add the missing tool on the next request of the Claude Messages API message thread and finds that tools can't be sent at that point.

A thread begins with a create request, and every request after it is a continue request. Continue requests can't include `tools`. Anyone using async tools on a thread therefore declares the wait tool on the create request, at the very start.

If the bot's thread was created without the wait tool, the fix is to replay the conversation in a new create request whose `tools` includes it. Because that replay changes `tools`, some models require leaving the `thinking` blocks out of the replayed messages. For future conversations, the developer puts the wait tool in every create request.